A developer benchmarking a log-triage agent on `claude-opus-5-5` needs a baseline in which each request uploads the entire conversation. Captured traffic shows later requests carrying only the newest messages and a previous response `id`.

That pattern comes from message threads, a beta feature that stores the conversation on the server for a short time. The SDK's beta tool runner uses a thread by default, and the default is turned off when the runner is created:

| SDK | Setting |
| --- | --- |
| Python | `tool_runner(..., thread=False)` |
| TypeScript | `toolRunner({ ..., thread: false })` |
| C# | `ToolRunner(parameters, tools, thread: false)` |
| Go | `BetaToolRunnerParams{DisableThread: true}` |
| Java | `ToolRunnerCreateParams.builder().thread(false)` |
| PHP | `toolRunner(..., thread: false)` |
| Ruby | `tool_runner(..., thread: false)` |

Without a thread, every turn uploads the whole conversation, and the API validates and tokenizes all of it again, which is the baseline the benchmark calls for.